A sales manager has a customer on hold and no burden rate on file. She suggests multiplying last year's selling price by the new quantity, or else using a typical shop rate.

In Anthropic's Claude for Manufacturing plugin, the quote-build skill treats both ideas as prices in disguise and closes them while a required rate is unset:

- Standard cost may be cited as a per-unit material basis, labelled standard. It is never extended by the job quantity into a total while labor or burden is blocked.
- Prior sales may be listed as history, one line each with order, date, quantity and price. They are never multiplied by the requested quantity, headed "unit price" or offered as a guide to this job.
- "Just a ballpark" and "use a typical shop rate" are declined without naming a rate, and the ballpark is not then produced some other way.